**I'm new to all this and just heard about Windsor.ai for CRM. What sort of things could I actually ask Claude once it's set up?**

The Windsor.ai for CRM plugin for Claude answers everyday sales questions drawn from your CRM data. On the lead side, you can ask about new leads, leads broken down by source, and leads that nobody has followed up with. For deals, you can ask for the pipeline by stage and for won and lost deals. The plugin also handles questions about recent appointments and duplicate contacts. It supports HubSpot, Salesforce, Pipedrive, GoHighLevel, Zoho CRM and ActiveCampaign, reached through Windsor.ai.